**Q: Once the Brand Voice plugin produces a draft, do I just get the text, or is there some account of why it's written that way?**

You should get an account along with the draft. The last step of the brand-voice-enforcement skill in Tribe AI's Brand Voice plugin, called "Validate and Explain", has Claude do four things after generating content. It briefly highlights which brand guidelines were applied, explains the key voice and tone decisions, notes any areas where the guidelines were adapted for context, and offers to refine the content based on your feedback.